**Q: When is it worth defining a permanent subagent in Claude Code instead of just asking for one each time?**

Repetition is the cue. When the same kind of subagent keeps getting requested, such as a security reviewer, a test writer or a docs proofreader, it can be defined once as a custom subagent. Anthropic's April 2026 guide says custom subagents work best in these situations:

- A specialist should be available for Claude to delegate to automatically when a task matches.
- The work benefits from a tightly scoped system prompt and restricted tools.
- The configuration should be shared across a team or reused across projects.